Amara organizes a regional trade fair and wants one template for every exhibitor's paperwork. It has to repeat a row per booth, show some text only in certain cases, carry each exhibitor's logo, print a scannable code and leave room for signing. Simple fill-in fields are not enough.

Her team builds documents with Carbone, a declarative templating language, so the Carbone Skill from the Claude plugin marketplace fits the job. Beyond basic tags, the skill covers Carbone loops, conditions, formatters and aggregators. Its listing also names advanced features: dynamic images, barcodes and digital signatures. Those match her list: loops for the booth rows, conditions for the optional text, dynamic images for logos, barcodes for the scannable code and digital signatures for signing. After installing the Carbone Skill, she describes the template to Claude and asks for those features by name.